Slides that look like they come from the seller's own company need that company's colors. When asking Claude for a deck, such as a sales proposal, the way to supply them is to upload the company logo along with the request. Claude pulls the colors out of the logo and applies them across the presentation, which keeps the design on brand.